# Flashcards: Claude SDK error names that are easy to confuse

**Front:** In the Claude Python SDK, the client stopped waiting for a response.
**Back:** Catch `APITimeoutError`. The TypeScript SDK calls the same client timeout `APIConnectionTimeoutError`.

**Front:** Which class covers any connection failure before a response arrives?
**Back:** `APIConnectionError` does, in both Python and TypeScript. It includes the client timeout, so list the timeout class above it.

**Front:** A Python stream from the Claude API drops or stalls halfway.
**Back:** The exception is `httpx2.TransportError`. It comes from `httpx2`, the HTTP library that the SDK uses, and `APIError` does not catch it.

**Front:** A TypeScript stream opened with `client.messages.stream()` loses its connection.
**Back:** It throws `AnthropicError`.

**Front:** The same drop happens on a TypeScript request sent with `stream: true`.
**Back:** The runtime's own error surfaces, for example `TypeError`.

**Front:** What does `AnthropicUnauthorizedException` mean in the Claude C# SDK?
**Back:** It represents HTTP 401, a credential problem. Python and TypeScript name it `AuthenticationError`.

**Front:** What is the C# counterpart of `PermissionDeniedError`?
**Back:** It is `AnthropicForbiddenException`, thrown for HTTP 403, when the API key lacks permission for the resource.

**Front:** Name the HTTP 422 class in each of the three SDKs.
**Back:** Python and TypeScript use `UnprocessableEntityError`, and C# uses `AnthropicUnprocessableEntityException`.